For a marina berth-scheduling assistant, a developer built a health dashboard with a single green tile fed by the Admin API's `healthy` field. It can stay green through an outage.

With Amazon S3 customer-owned storage in Enterprise Frontier Safeguards (EFS, in beta), an inconclusive daily check leaves the status untouched even if the bucket has stopped working. Status alone is therefore unreliable, and a failure email should not be waited for either.

The direct signal is the bucket's contents. While the assistant sends requests, watch for new objects under `slab/` or `safeguards-data/slab/`, and investigate when they stop appearing.

One case needs a different reading. If the storage destination was selected for the workspace within the last few hours and nothing has arrived under those prefixes, the change might not have taken effect yet.